**Side by side: a retired Claude model and a removed Claude API parameter**

Anthropic deprecates two kinds of things on the Claude API. Models are retired regularly as newer ones launch. Request parameters are deprecated occasionally, once they no longer apply to current models. One example of each shows how the two cases differ.

| | Claude 1 and Claude Instant models | `temperature`, `top_p`, `top_k` |
| --- | --- | --- |
| Status | Retired | Removed in API version `2026-10-21` |
| What ends support | A retirement date: November 6, 2024, announced to developers on September 4, 2024 | A new model that rejects the parameter, or a new API version that removes it for every model |
| Error | 404 `not_found_error` from the Messages API on the Claude API | 400 error |
| Recommended replacement | `claude-haiku-4-5-20251001` | Omit the parameters and use prompting |

The error code points to the cause. A 404 `not_found_error` on a request that names `claude-instant-1.1` or `claude-1.2` means the model is gone, and the fix is a new model ID. Every Claude 1 ID from `claude-1.0` to `claude-1.3` and every Claude Instant ID from `claude-instant-1.0` to `claude-instant-1.2` maps to the same replacement.

The parameter error depends on the API version and the model. Under `2026-10-21`, including any of the three parameters makes the request fail. Under earlier versions, the failure occurs when the value is non-default and the model is Claude 4.7 or later or Claude Mythos Preview.

An old integration can have both problems at once. Swapping in `claude-haiku-4-5-20251001` fixes the model ID, but a request that still includes `temperature` fails under API version `2026-10-21`.